**Turning off SDK tracing in a C# Bedrock client**

An application that does not want the Anthropic C# SDK's built-in OpenTelemetry tracing has two ways to disable it. Native tracing became part of the Anthropic.Bedrock package on 2026-10-14, with version 0.14.0. Without changing client code, you can set:

```
ANTHROPIC_OPEN_TELEMETRY=false
```

In code, pass the following when initializing the client:

```csharp
OpenTelemetry = false
```